The `ISSUES.md` file of openshell-policy, a reference implementation in the anthropics/claude-quickstarts repository, states the environment in which its NVIDIA OpenShell issues were observed. Unless an entry is marked otherwise, that environment was OpenShell 0.1.2, with the gateway, supervisor and sandbox images at tag `:0.1.2`, the docker compute driver, and the gateway running in a container with mTLS. The host software was Docker Desktop 29.8 on Apple silicon, and the configuration was the one in the project's `stack/openshell/` directory.